Outbound traffic is locked down in the Kubernetes release that connects a podcast network's internal tools to Claude. Its two existing servers run as pods in the release's namespace. A third, for ad-slot inventory, is being added, and the engineer asks whether the route alone is enough.

It isn't when the egress policy of the Claude Enterprise MCP (Model Context Protocol) tunnel Helm chart is on. Besides the route that maps a name to the server, the top-level chart value `networkPolicy.egress.mcpServers` also needs the new server.

That list has a side effect. By default, a rule allows all pods in the release's namespace, and the first entry ends that rule. The podcast network's list is empty, so the two existing servers rely on the default. The engineer therefore adds all three servers to `networkPolicy.egress.mcpServers` in the same change, then applies it to the running tunnel stack.